**Q: Who can switch the Cowork built-in browser on or off for the whole org, and where?**

An Owner or Primary Owner of the Team or Enterprise organization does it. The built-in browser is Claude's own browser inside the Claude Desktop app, and Claude Cowork's use of it is controlled by one organization setting:

1. Sign in to Claude as an Owner or Primary Owner.
2. In Organization settings, find **Built-in browser** and turn it on or off.

Since the feature is rolling out gradually, the setting may be missing until the rollout reaches your organization.